A platform administrator reviewing commit history finds three kinds of co-author names on work done with Claude Code: full model names such as `Claude Sonnet 5`, plain `Claude`, and `Claude Code`. She wonders whether someone has been editing them.

All three can come from the default trailer, `Co-Authored-By: <name> <noreply@anthropic.com>`, which Claude Code adds while `attribution.commit` is unset. Normally `<name>` is the model name, and two fallbacks cover the remaining cases. If Claude Code recognizes the model as a Claude model but can't confirm its exact version, the name is `Claude` alone. If the model ID matches no Claude model, the name is `Claude Code`. A third-party model served through a custom `ANTHROPIC_BASE_URL` is an example of that second case.

Should she want fixed wording instead, `attribution.commit` accepts a custom string in any settings file.